The `scheduler.max_concurrent_turns` setting on a self-hosted Claude Managed Agents server is one of two remedies for scheduled runs that are often late; adding a server is the other. Delays arise when every server is busy: a run of a scheduled deployment (an agent started at set times) holds back for up to 30 minutes so people's messages go first, then starts. If its schedule comes due several times in that period, it runs once.